The span of a call that the API runs has two properties worth knowing before reading OpenTelemetry traces from Claude Managed Agents, a beta feature (header `managed-agents-2026-04-01`), in a session with async tools. First, its position: it is a child of the turn span in which the call runs, where a turn span is the span that covers one period of `running`. Second, its timing: it can overlap model requests, so its interval and a model request's interval may share part of the timeline.